**Keeping strangers' messages from unlocking a Managed Agents tool**

A public chat product built on Claude Managed Agents might copy visitors' words into `user.message` events or into the description of a `user.define_outcome` event. For tools under the `auto` policy, the server's evaluation takes those words as the developer's own intent, so a visitor's text can result in a call being allowed. Decide which tools that visitor must not run unreviewed, and give each of them the policy that pauses for approval, `always_ask`.

```json
{ "name": "write", "permission_policy": { "type": "always_ask" } }
```